**Same caching request works on the Claude API, fails on Bedrock**

*We ported our app to Amazon Bedrock via `bedrock-runtime`, and requests with `cache_control` at the top of the body now return 400. Does Bedrock lack prompt caching?*

Prompt caching is supported there, but automatic caching is not. The top-level `cache_control` field, which lets the system choose where the cached prefix ends, works on every platform except Amazon Bedrock (`bedrock-runtime`). That platform answers it with a 400 error.

Remove the top-level field and switch to explicit cache breakpoints, meaning `cache_control` placed on individual content blocks. A system prompt block looks like this:

```json
{
  "type": "text",
  "text": "You are a helpful assistant.",
  "cache_control": { "type": "ephemeral" }
}
```